An agent's ID has to outlive the process that created it, because every later session in Claude Managed Agents (beta) references that ID. A developer can store it directly: a guarded setup script saves the returned ID in an environment variable, a config file or a secrets manager. The CLI can handle it instead, when the agent definition is kept as a version-controlled file. In that case the ID is written to `claude-lock.json` by the sync command, `ant apply`.